**Q: I'm reviewing our GitHub App installs. Which permissions does PR Steward use, and could it edit our workflow files?**

PR Steward, Anthropic's agent for open pull requests, acts on GitHub as a GitHub App. For a session in an Anthropic-hosted environment, that app has read and write permissions on contents, pull requests, and issues. Your installation of the app can grant more: read on checks and statuses, and write on Actions. Workflow files depend on one further grant. On github.com, your installation can grant write on workflows, and that permission lets PR Steward push changes to workflow files. Check what your own installation has granted against the app's permission list to see which of these optional permissions apply to you.